**"Restrict organization creation" in Claude**

"Restrict organization creation" is an option in a Claude organization's Identity and access settings. With it enabled, people blocked by a Microsoft Entra ID SSO/SCIM email mismatch see a clear error instead of landing on a personal account. If it wasn't enabled before the mismatch was fixed, some people may already have created free personal Claude accounts, known as rogue free accounts; contact Claude Support to remove them. The mismatch scenario covers Enterprise plans and Console organizations using SCIM provisioning.